**Why a pilot of the unified Claude experience can reach extra users**

A role-based pilot in a Claude Enterprise organization can end up larger than planned. Anyone with a built-in role, or a role on "All capabilities" or "All generally available", receives the merged chat and Cowork experience, because those roles can't be deselected when the organization setting is enabled. To keep the pilot small, move those users beforehand and deselect all remaining non-pilot roles in the list shown while turning on Chat and Cowork unified.